Errors about bundles and plugins in the beta Claude Tag API can be told apart by their `error_code` string. Three codes begin with `bundle_`: `bundle_attachment_not_supported`, `bundle_limit_exceeded` and `bundle_on_call`. Among the plugin codes is `plugin_limit_exceeded`, carried by `BetaPluginLimitExceededErrorDetails`. The three bundle codes are carried by `BetaBundleAttachmentNotSupportedErrorDetails`, `BetaBundleLimitExceededErrorDetails` and `BetaBundleOnCallErrorDetails` respectively.